**Q: `claude plugin validate` complains about `${CLAUDE_PLUGIN_ROOT}` in one of my hooks, but stays quiet about a PowerShell hook that uses it the same way. Why the difference?**

The Claude Code validator warns when a plugin path variable (`${CLAUDE_PLUGIN_ROOT}`, `${CLAUDE_PLUGIN_DATA}`, or `${CLAUDE_PROJECT_DIR}`) sits outside quotes in a shell-form command in a hooks file. Shell form means the command string is passed to a shell. The exception is a hook that sets `shell` to `"powershell"`, which doesn't trigger the warning, and that explains your quiet hook.

For the flagged hook, wrap the variable in double quotes so a path with spaces remains one word, as in `"${CLAUDE_PLUGIN_ROOT}"/scripts/process.sh`. Alternatively, use exec form with `args`, where each path is one argument without quoting.